**`N userConfig options not yet set`**

Claude Code can print this line after `claude plugin install` in the shell when some of the plugin's `userConfig` options remain unset:

```text
N userConfig options not yet set — run /plugin configure <plugin>@<marketplace> in Claude Code, or pass --config KEY=VALUE.
```

When any option counted in that line is required, `(M required)` follows `not yet set`. The message names both ways to provide values: `/plugin configure` inside a session, or `--config` on the shell command.